When a request to create a Workspace depends on Access Transparency while that feature is switched off, and the request itself is unable to enable it, the Claude API answers with HTTP 400. The next step is spelled out in the `message` of the error, so that text is the place to look. On `POST /v1/organizations/workspaces`, this case is identified in `error.details.error_code` as `access_transparency_required`.